**Q: I'm debugging an odd answer in Claude Code and would love to see, per request, what the model was told and what it replied. Is that in the traces somewhere?**

It is, if you activate detailed beta tracing (`ENABLE_BETA_TRACING_DETAILED=1` with `BETA_TRACING_ENDPOINT`) and set `OTEL_LOG_USER_PROMPTS`. The `claude_code.llm_request` span then carries `system_reminders`, the text of the system reminders among the request's new messages; `system_prompt_preview`, the first 500 characters of the complete system prompt sent with the request; and `response.model_output`, the text of the model's response.

These attributes are not part of the stable span schema, and values beyond the content limit (60 KB by default) are truncated. Detailed tracing is for debugging, not production, and interactive CLI sessions need an allowlisted organization.